**I found `INC-2024.md` in the anthropics/oncall-kit repo. Is that a write-up of a real outage Anthropic had in May 2026?**

No. `test-fixtures/corpus/threads/INC-2024.md` in the anthropics/oncall-kit GitHub repository is invented, and its heading says so: "INC-2024 — 2026-05-28 (FICTIONAL — test fixture)". It belongs to a test-fixture corpus of incident threads kept under `test-fixtures/corpus/threads/`.

The file reads like an incident-channel chat. `alerts-bot` reports `runner-orphans` firing at 08:31, and the fictional responder Priya Shah picks it up. She checks `runner.available` by pool, autoscaler logs and node status, then compares node image and driver versions against last known good. The root cause is "orphaned agents accumulating slowly", the fix is "reaped; fixed teardown", and the thread resolves at +16m with metrics back to baseline. None of this records a real incident.